**Checking which domain was verified for a Claude Enterprise organization**

An Organization Owner or Primary Owner on Claude Enterprise who needs to know which domain was verified for domain capture can find it in an audit log export covering the past 180 days. The verified domain is written to the event info field `domain`. The event that carries it has no entity type and a date added of 2024-09-04. In the `event` column it reads `org_domain_verified`.